**Finding machines with stale Claude Code managed settings**

A gateway operator who wants to know which machines are still running old Claude Code managed settings can look at a hash carried on requests. Claude Code computes a `sha256:` hash over the managed settings a session loaded and sends it in the header `x-claude-code-managed-settings-checksum`. Clients need Claude Code v2.1.327 or later. Two warnings apply: don't rely on this value as a security control, and handle it as sensitive data, just as you would the `managed_settings.resolved_sha256` attribute.